If a Claude Code Remote Control server won't start, or its sessions ignore an option you supplied, look at what sits between `claude` and `remote-control` in the command, including anything a wrapper script inserts. A global flag in that position never reaches the sessions the server makes available to your phone or browser. The server tolerates some of them, `--model` and `--verbose` for example, and refuses to launch with the rest. For a settings file, put `--settings` after `remote-control`.